**Step one for Claude Platform OAuth is generating a key pair for my app to sign JWTs with, right? That's how I remember RFC 7523 setups going.**

Skip that step, because your app isn't the signer. Claude Platform OAuth (beta) uses a variation of RFC 7523's `private_key_jwt` method in which the client assertion, the JWT that authenticates your app, is both issued and signed by your identity provider. Your back end obtains that JWT and passes it along as `client_assertion`.

The token's `iss` therefore names your identity provider's issuer, and its `aud` is the audience configured for your app. When the request arrives, `auth.claude.com` checks the assertion against two things: the keys registered for that issuer, and your app's settings.